After a refactor that starts sorting tool definitions alphabetically, conversations already in progress on the Claude API will send the same tools in a new sequence. Their earlier thinking blocks remain valid, on the condition that no tool was altered along the way. The reason lies in preserved thinking's prefix check, which confirms that what precedes a replayed thinking block is unchanged: it matches entries of the `tools` array by name, as a set, and takes no account of their order.